**Q: If something is on the Model Context Protocol roadmap, can I count on it shipping in the next spec?**

No. The Model Context Protocol (MCP) roadmap, last updated 2026-11-16, reflects current thinking and is not a set of firm commitments. It describes the Core Maintainers' vision for the protocol over the coming six to twelve months, including the priority areas and the deliverables expected from Working Groups and Interest Groups. Priorities may shift, and a listed item may be deferred or delivered differently than described. The uncertainty runs the other way too: work that the roadmap doesn't mention may still be included in the release.